A wedding photographer named Idris has thousands of pictures, a clear sense of his style and no site on which to show them. He wonders whether a description of his work could be enough to start from, or whether he has to plan every page first.

According to its listing in the Claude marketplace, the WordPress plugin for Claude starts from a description. The listing puts it this way: "Describe your business, portfolio, or store, and get a complete site tailored to your needs." A portfolio is one of the three cases named, so Idris's project fits. His step is to tell Claude, in conversation, what the portfolio is and what he needs from it. The same route is offered to someone describing a business or a store.